If a Claude API request includes thinking before the reply, that thinking period is part of the wait for the first output. The timer keeps running through it and ends only once text or a tool call follows. Measured this way, the interval is time to first visible output, which the `/claude-api latency-optimize` workflow lists under the name time to first output, abbreviated TTFT. The start of thinking is not the event that ends it.